**Create Bundle Domain and List Bundle Domains (Claude Tag)**

Create Bundle Domain is an endpoint of the Claude Tag beta organization API that allows or blocks requests in the sessions that can use a Bundle. List Bundle Domains, on the same path, returns the hosts a Bundle allows or blocks, newest first by `created_at`.

```
POST /v1/organizations/claude_tag/bundles/{bundle_id}/domains
GET  /v1/organizations/claude_tag/bundles/{bundle_id}/domains
```

In an Anthropic-hosted environment, a Bundle Domain does not apply to Claude's fetch tool or to API requests and Git operations on GitHub.